Equity Research is a plugin listed in the Claude plugin marketplace at claude.com/marketplace/plugins/equity-research. Its listing summarizes it as "Equity research tools: earnings analysis, initiating coverage reports, and research workflows." Those three items define the plugin's stated scope: examining company earnings, preparing the reports that begin coverage of a company, and supporting the workflows of equity research. The marketplace page carries an "Add to Claude" link.